A salesperson at a furniture wholesaler leaves her laptop in a taxi, still logged in to Claude. The security team wants her sessions closed but has no reason to remove her from the company's Claude Enterprise organization. A single Admin API call does this, a capability Anthropic announced in beta on November 5, 2026. The call signs the member out by ending her sign-in sessions on every browser and device, and apps like Claude Code have to sign in again. She stays a member of the organization and can sign in again afterwards. The team should know what the call leaves alone: it doesn't end API keys, cloud sessions already running, or scheduled routines.